`/memo` and `/research-start [issue]` are student commands in Anthropic's legal-clinic plugin for law school clinics, in the anthropics/claude-for-legal repository. `/memo` is for analyzing a case internally and produces an IRAC-format memo with research gaps flagged. `/research-start [issue]` is for beginning legal research and produces a roadmap of statutes to check, case law areas and search terms. The roadmap's items are leads, not authoritative citations.